An advertiser who wants to know how Meta (Facebook and Instagram) and TikTok campaigns did against the previous period can get a read-only scorecard from Adspirer's plugin for Claude. Alongside the comparison it lists the top problems and next actions. In Adspirer Social Ads, the command that gives this scorecard is `/performance-review`.